The reply-to-`user` cut in keep-tail compaction (Claude Messages API, beta) ends the summarized part on an `assistant` reply and begins the kept tail with the following `user` message. For applications returning thinking blocks on a model with preserved thinking, this placement meets the kept-thinking condition about cut position; the remaining conditions for kept thinking still have to hold. In Python, when each turn is one `user` message plus one reply and `history` ends with a reply:

```python
KEEP_TURNS = 2
split = -2 * KEEP_TURNS
older, recent = history[:split], history[split:]
```